**Max page size for listing memory versions on Bedrock?**

It is 100, with one exception. On the beta List Memory Versions endpoint for Managed Agents memory stores on Amazon Bedrock, the `limit` query parameter sets the most versions that a page can hold. It accepts values from 1 to 100, and it defaults to 20 when you leave it out.

```
GET /anthropic/v1/memory_stores/{memory_store_id}/memory_versions?limit=100
```

The exception is `view=full`, the setting that includes each version's `content` in the response. With `view=full`, a page holds at most 20 versions, so asking for `limit=100` together with it still gives you no more than 20 per page.